**A pairing session on schema transformation in the Claude SDKs**

Priya had inherited a JSON schema for warehouse shipment notices and wanted to use it with structured outputs, the Claude API feature that holds Claude's response to a JSON schema supplied in the request. Her colleague Tomas sat down to go through it.

"It comes from our OpenAPI spec, not from a type in our code," she said.

"Then it goes in as a raw schema, plain JSON inside `output_config.format`," Tomas answered. "Before sending it, put `additionalProperties` set to `false` on every object and delete `nullable`, which is an OpenAPI keyword and not part of JSON Schema."

"How do I know whether the remaining keywords are accepted?"

"The structured outputs schema rules decide that. They define the supported JSON Schema features, and an unsupported one gets you a 400 error."

Priya scrolled through the constraints in the file. "Do I have to rework all of this by hand?"

"Look at the structured outputs SDK helpers first. The Claude SDKs can transform a schema for use with structured outputs, and the Java, PHP and Ruby SDKs come with options. The shipment service is in Java, so check the Java options."

"The label printer service is in Rust."

"In the Rust SDK, pass the schema through `anthropic::json_schema::transform()` before you send it. That function moves constraints the API doesn't support into field descriptions."

She pointed at the length of the file. "This thing is big, too."

"That's a separate check," he said. "The schema rules also place limits on how complex a schema can be, and they cover schema compilation. Compare the schema you actually send against those limits."